A student has an Anthropic key ready and is assembling a search tool for her lecture notes. She is puzzled about which credential the vector step needs and would rather not type it into a notebook cell.

In the Claude Cookbook guide on retrieval augmented generation (RAG), published July 2, 2024, embeddings come from Voyage AI, which requires its own API key. The Python class `SummaryIndexedVectorDB(name, api_key=None)`, the guide's store for summary-enhanced document chunks, creates its embedding client like this:

```python
class SummaryIndexedVectorDB:
    def __init__(self, name, api_key=None):
        if api_key is None:
            api_key = os.getenv("VOYAGE_API_KEY")
        self.client = voyageai.Client(api_key=api_key)
```

She has two choices. She can pass a Voyage AI key as `api_key`, or she can set the `VOYAGE_API_KEY` environment variable and supply only the name, in which case the class reads the key from the environment.